**Q: How does Anthropic's lesson-planning skill for teachers lay out a high school science class?**

The `k12-lesson-plan-creation` skill, published in Anthropic's GitHub repository anthropics/k12-teacher-skills, has a science reference file that defines a separate lesson structure for each grade band. For grades 9–12, the emphasis falls on mathematical modeling, societal dimensions and sustained investigation. A lesson in that band moves through six phases in this order: Launch Phenomenon → Investigation → Scientific Argumentation → Explanation/Modeling → Science-Society Connection → Formative Check. Students start by explaining an observable phenomenon on their own, then gather and debate evidence, build an explanation or model, and link the science to a real-world question. They finish by revisiting their first explanation.